# Troubleshooting: MCP Governance Working Group meetings

These entries cover common points of confusion about meetings of the Model Context Protocol (MCP) Governance Working Group (WG).

**No agenda has appeared. Is the session off?**
It is still on. The monthly 60-minute working session is a standing slot, and an empty agenda does not cancel it. Leads publish an agenda in the `#governance-wg` Discord channel at least 48 hours ahead only when items are known.

**The Lead has not joined, and people are waiting.**
Any attendee can start the session and record it, because the invites are created from a project account. The time is meant for doc work, member coordination and scheduled deliberation.

**Sessions keep coming up empty.**
After three consecutive sessions with neither attendance nor agenda items, the Leads propose a reduced cadence or the group's retirement to the Core Maintainers. Both conditions matter: a session that people attended without an agenda does not count toward the three.

**The time slot does not suit me. Who decides?**
WG Leads settle meeting logistics and scheduling autonomously. The same autonomy covers the WG roadmap and review-queue submissions, the prioritisation of proposals within the WG, and editorial revisions to existing governance docs, the last with a documented rationale.

**I cannot find the WG's office hours.**
The group runs none. Open Q&A takes place in `#governance-wg` and at the Core Maintainer office hours that serve the whole project.

**Can I post my question in GitHub Discussions?**
Discussions in the specification repository are kept for meeting notes only. The `Meeting Notes - Governance WG` category is to be created during charter setup, so it may not exist yet.